# Team chat transcript: restoring a reviewer agent

*The channel for a self-hosted Claude Managed Agents server. A reviewer agent, used as a subagent by a release coordinator, had been paused and then unpaused.*

**Dana:** Reviewer is `active` again. I'm ending its unfinished turns now. Just its own sessions, right?

**Marek:** Every one of them that hasn't ended, plus the sessions of coordinators that use it and aren't paused. You have to be an administrator.

**Dana:** I am. The coordinator's sessions aren't in the reviewer's session list, though.

**Marek:** That list leaves them out. Look for sessions with the reviewer in `agent.multiagent`, or `Agent.Multiagent` in C# and Go. We should have paused that coordinator too. Pausing a subagent doesn't pause the coordinator's session, its sandbox can keep its access, and the subagent's calls can start or finish even at `paused`.

**Dana:** Noted. What do I send per session?

**Marek:** A `user.interrupt` event by itself. Give it a few seconds, read the status, then list events with `order` set to `desc` so the newest are on top. Repeat as needed.

**Dana:** The example I'm pasting points at `https://api.anthropic.com`.

**Marek:** Change it to `$ANTHROPIC_BASE_URL` before you run it, or your token goes to Anthropic. Same for the server's key.

**Dana:** Fixed. One more: the reviewer's workflow run still says paused.

**Marek:** Expected. Runs that paused with the agent stay that way after the unpause, and the paused time counts toward their time limits. When you want it to continue, message its session and ask the agent to resume the run.